When a one-click action in the email-agent demo needs AI-written text, such as a digest of several emails, its TypeScript handler puts the material into a prompt and awaits a string. The CEO summary template in `anthropics/claude-agent-sdk-demos` does this by ending its prompt with `${emailContent}`, the formatted text of the emails it found, and setting `maxTokens: 2000`. The method on the handler's `ActionContext` that performs the call is `callAgent`:

```typescript
const summary = await context.callAgent<string>({ prompt, maxTokens: 2000 });
```